Not every item deferred during a language port has to be fixed. A `BUG(port)`, `TODO(port)` or `PERF(port)` marker can instead have its resolution written beside it and be removed in one reviewed change, an outcome called "document and close". The alternative is "fix now". Claude must assign one of these two labels to every marker and justify each choice in a single line when following "06 — Post-parity burndown" in Anthropic's Claude Code Migration Kit.